Eligible organizations that plan to send protected health information (PHI) to supported Claude API features can do the paperwork and the configuration in one place. They need to read and execute the Business Associate Agreement (BAA), and they need HIPAA readiness switched on for the organization. Neither step is enough alone, since the signed BAA and the HIPAA-enabled organization are both prerequisites. The place that handles both steps is the Claude Console, although PHI processed through the Console interface itself falls outside HIPAA readiness.